After a dependency bump, a backend developer sees compile errors in code that reads a small three-field entry from a beta Messages response. The imported type name still exists, yet it now describes a different object.

The cause is a rename in version 0.122.0 (2026-08-27) of the Anthropic TypeScript SDK. The beta Messages type for the `{type, skill_id, version}` entry in `BetaContainer.skills` had been called `BetaSkill`, and that release renamed it `BetaContainerSkill`. The name `BetaSkill` was given to the Skill object returned by `client.beta.skills.create()`, `retrieve()` and `list()`, replacing `SkillCreateResponse`, `SkillRetrieveResponse` and `SkillListResponse`.

The fix is to annotate container entries as `BetaContainerSkill` and to use `BetaSkill` wherever the three old response types appeared. The request-side type `BetaSkillParams` kept its name, so imports of it stay as they are.